Higher schema complexity limits are one way Claude Opus 5.6 differs from Claude Opus 5.5. The clearest effect is on strict tool use: a request to Claude Opus 5.6 can carry 256 strict tools, meaning tools defined for strict tool use. On Claude Opus 5.5 the same count is limited to 20. Both figures apply to a single request.